A head of engineering has spent two years refining how her company grades outages, who takes command and who writes to executives. A team now proposes adding Claude to its incident channel, and she worries that it will bring a competing process or start sending updates to leadership.

The `ONCALL.md` policy template in Anthropic's On-Call Kit addresses both worries. Incident severity levels, incident command and stakeholder communications remain the team's existing incident-management process: "this kit plugs into that process and does not replace it." The template has a placeholder, `{{link to your incident process / severity definitions}}`, where the team points to what it already uses. The policy then sets two limits: Claude never runs an incident, and it never communicates to stakeholders beyond the on-call channel. Her incident commanders and her update process keep their roles.